Marco handles marketing for a small chain of lash studios. He needs more than appointment lookups, because his week also involves contact records, open deals and automated workflows. He asks whether a salon-focused plugin would leave him stuck with salon tasks only. According to its listing in the Claude marketplace, Beauty Salon CRM by MakeBox includes all MakeBox tools for GoHighLevel, "not only salon work." The listing puts the count at more than 700 actions, and names contacts, conversations, calendars, deals and workflows among the areas they cover. GoHighLevel is one of the two CRMs the plugin works with when connected through MakeBox; the other is MakeBox CRM. For Marco, that means the same plugin that books visits also reaches the deals and workflows he manages in GoHighLevel.